**Notes about a runner's sore knee**

A running-coach app keeps a single text blob per athlete, with lines such as "left knee sore, prefers morning runs", and pastes it into every prompt. The blob has no organization, and the developer has begun inventing tags so that Claude can ask to update it.

The Memory tool on Claude Platform is what to look at before that tag language grows. It works through commands and a directory structure: the commands take the place of the invented tags, and the directory structure gives the athlete's notes an organized home.

There are also documented implementation patterns for the Memory tool, so the developer has examples to follow when wiring it into the app. The commands, the directory structure and those patterns are described in the Memory tool documentation on platform.claude.com.